**`thread` and the advisor tool: two limits on `thinking`**

`thread` places a Claude API request in a message thread, and for the life of that thread the `thinking` configuration stays as it is. Two subfields are exempt: `display`, which chooses the text shown in thinking blocks, and `block_binding`, a preserved thinking field that needs the `thinking-binding-controls-2026-08-01` beta. The advisor tool, listed in `tools`, limits `thinking` in a different way. With it present, the field governs the executor and nothing else.